Each `DIR/extra_q{k}.md` query in the math-proof `siege` skill has to be self-contained. The engine that answers it, a worker sub-agent, sees only that file followed by the problem statement. The judge writing the query therefore includes inline whatever results or definitions the query builds on, and it does not copy the problem into the file.